`IAuthService` is a Level 1 service in the Zoom Windows Meeting SDK's singleton tree, and it has two Level 2 children. `IDirectShareServiceHelper` is a leaf with nothing below it. `INotificationServiceHelper` opens the route for batch inviting contacts, a task that therefore goes through the auth service and not through `IMeetingService`. The Zoom plugin's singleton hierarchy guide in Anthropic's knowledge-work-plugins repository shows the full route:

```
IAuthService → INotificationServiceHelper → IPresenceHelper → IBatchRequestContactHelper
```